An operations director checks the same production view regularly and asks where it is kept, whether it counts as the official record, and whether it follows different design rules from the one-off reports.

In the Claude for Manufacturing plugin there are two live dashboards, Operations and the Quality Register. Unlike other deliverables, which are produced in the conversation for the user to place, these two are published to the user's own Claude artifact store and updated in place, following the plugin's `live-dashboard.md` file. Two limits apply to that store: it is not Microsoft 365 (M365), and it is not a system of record. The director should therefore not treat a dashboard as the official record. On design, everything in the plugin's artifact style guide applies to both dashboards unchanged.